An elevator maintenance company writes a handover checklist for each new link between claude.ai and its service-call server. The line about the installation credential says only "clean up," and a new hire asks who does what.

For an MCP tunnel in Claude Enterprise, that credential is the setup token. Retiring it takes three steps, done once for each setup token:

1. An Owner (Owner or Primary Owner) revokes the token under **Setup tokens** on the tunnel's page, if it isn't revoked yet.
2. The engineer prints the certificate authority (CA) fingerprint of each install of the tunnel.
3. The Owner compares those fingerprints with **Certificates** on the tunnel's page.

The comparison is needed because revoking a token doesn't remove a CA that the token added. When no setup token was ever created for the tunnel, the checklist can skip all three steps.